How many tokens did that call consume? A developer on a language-flashcard app has been guessing from word counts after sending card text over HTTP to be turned into vectors. She also needs to pair each vector with its card.

Her vectors are Voyage AI embeddings, the option Claude Platform's guide describes because Anthropic has no embedding model. The JSON reply from `/v1/embeddings` on the Atlas Embedding and Reranking API answers both questions:

```json
{
  "object": "list",
  "data": [
    {
      "object": "embedding",
      "embedding": [-0.013131560757756233, 0.019828535616397858 /* ... */],
      "index": 0
    },
    {
      "object": "embedding",
      "embedding": [-0.0069352793507277966, 0.020878976210951805 /* ... */],
      "index": 1
    }
  ],
  "model": "voyage-4",
  "usage": {
    "total_tokens": 10
  }
}
```

The top-level `object` is `"list"`. Every item in `data` has `object` set to `"embedding"`, an `embedding` array of floats, and an `index`. The `model` field names the model, here `voyage-4`, and `usage.total_tokens` reports the token usage she was estimating.